**Which files can go into single-cell QC in the Bio-Research plugin**

Data that comes out of 10X Genomics Cell Ranger as an `.h5` file can be checked for quality, and so can an AnnData `.h5ad` file produced in a scanpy or Python workflow. These two formats are the ones supported by single-cell-rna-qc, the single-cell RNA-seq quality control skill that Anthropic ships in the Bio-Research plugin of its GitHub repository anthropics/knowledge-work-plugins.